**Can I promise my product manager that every "no" from the Claude API gets a second try on another model once fallback is on?**

Don't make that promise, because two cases break it.

The first is a decline written in ordinary text. When the model's answer simply says that it won't help, fallback isn't triggered. That differs from a classifier refusal, where a safety check declines the request and the response has `stop_reason` set to `refusal`.

The second is a request that includes a schema, as with structured outputs or strict tool use. Such a request can get a refusal with no fallback attempt.

Your code therefore still needs a branch for refusals: discard any partial output and show the `stop_details` explanation, which can be `null`, or a message of your own.